Full replacement is what happens when you give Claude's on-demand compaction (beta header `compact-2026-09-04`) a summarization prompt: nothing of the API's default prompt remains once non-blank text is supplied. Supply none, and the API falls back on its own wording. The input to the summary is identical either way, namely the entire conversation with any earlier thinking. Your prompt may run to 16,384 characters, and it is sent as `instructions` in `{"type": "summarize", "instructions": "..."}`, the value of the `compaction` parameter.